**Lucid connector: import, integration and retrieval tools**

The Lucid connector in the Claude marketplace offers a set of tools for importing, integrations and retrieval:

- `import-claude-board-from-url`
- `lucid_import_integration_cards`
- `lucid_list_integrations`
- `lucid_get_script_catalog`
- `fetch`
- `get_mcp_resource`

Among these, `import-claude-board-from-url` is written with hyphens, unlike the underscore style of names such as `lucid_list_integrations`. The `mcp` in `get_mcp_resource` refers to the Model Context Protocol.